Which API does a plugin task call for? If the task is to upload a plugin or edit what it contains, the answer is the Plugins API. If it is to version-control the set of plugins Claude loads in Slack, deliver a plugin to a team through a pipeline, or keep one from loading, the answer is the Bundle plugins endpoints. These belong to the Claude Tag API (beta, Claude Enterprise only) and act on a Bundle, which gives Claude tools in Slack.